**Why an organization's connector credential should be narrowly scoped**

When several colleagues reach an external service through Claude with one identical credential, its scope has to suit all of them. This happens on Team and Enterprise plans whenever a custom connector, a link between Claude and a remote MCP server, is set up with a fixed credential such as an API key. Whoever chooses the key should pick one that covers only what the organization's members should access, since each person using the connector arrives at the service with it.